**On-demand reading versus reading in every chat**

Whether Claude sees a reference file in a given conversation depends on where the file is kept. The general behavior is that a file gets read when the task calls for it. One location works differently, since there the whole set of files can be read in each chat: that location is a Claude project. The shared store of files, written by the user and by Claude alike, is the folder with files, one of the items that can make up Claude's context window.